Taking over as Claude Enterprise administrator at a school network, Bashir wants to know what installation setting a Plugin ends up with when nobody has configured it individually.

The answer is in `default_installation_preference`, a field on each plugin marketplace returned by List Plugin Marketplaces (`GET /v1/organizations/plugin_marketplaces`). For a marketplace owned by the organization, it is the organization-wide setting given to every Plugin in that marketplace that has no setting of its own. Its named values are `required`, `auto_install`, `available` and `not_available`, and a value the API does not yet name is returned as stored.

For a member's personal marketplace the field is null, so Bashir can add `owner_type=organization` to the query to see only the organization's marketplaces. This is a Plugins API endpoint: Claude Enterprise organizations only, and not those with HIPAA readiness enabled.